A data analyst spots a machine on the floor map printing 104% availability and another tagged with the word *provisional*. She suspects a display fault in both.

Both are intended. In the floor schematic of the `daily-production-report` skill (Claude for Manufacturing plugin), availability above 100% is shown, not clamped: the cell prints the value as it is, so 104% is not trimmed to 100%. That number does not set the colour, because the machine's fill follows OEE (overall equipment effectiveness).

The second tag concerns how the data was matched. A machine whose figures rest on a normalization that has not been approved is marked *provisional*, exactly as it is in the report's tables. The analyst can read 104% as the figure the report holds, and the tag as a sign that approval is still outstanding.